A veterinary clinic's appointment assistant builds the name of its Claude model by lowercasing a marketing name from a config file and gluing on a date suffix. The requests now come back as API errors.

The string-building is the problem. The Claude API needs an exact, valid model ID in each request, and an ID that was guessed or assembled by hand causes an error when it is wrong. The developer should delete that code and store a real ID as is.

Some models have an alias as their recommended identifier, and the alias is the preferred form wherever one is available. For Claude Opus 4.8 the alias is `claude-opus-4-8`. When the developer needs up-to-date information about models, the Claude Models API can be queried directly; in the Python SDK, `client.models.list()` goes through all models, each with its `id`.